**My script inside a self-hosted runner session reads `CCR_AUTO_MODE_ALLOW`, and the variable has vanished. Why?**

The runner stopped handing it over. Claude Code 2.1.295 (October 8, 2026) changed the self-hosted runner so that three variables are no longer passed into a session's environment: `CCR_AUTO_MODE_ALLOW`, `CCR_AUTO_MODE_ENVIRONMENT` and `CCR_AUTO_MODE_SOFT_DENY`. Anything running inside a session that counted on the runner to supply one of them will not receive it that way from this version on. Check your scripts for all three names, since the other two were dropped in the same change.